The Claude apps gateway was announced as available in an entry on Anthropic's changelog at claude.com, titled "Manage Claude Code deployments on your cloud provider with the Claude apps gateway". The entry lists the department as "IT and admins" and the account type as "API". It describes the gateway as a self-hosted control plane for running Claude Code on Amazon Bedrock, Google Cloud, or Microsoft Foundry.